**I'm about to clean out my Claude chat history, but I've put real work into my projects. Will those disappear along with the chats?**

They won't. On Anthropic's consumer products, such as Claude Free and Claude Pro, deleting a conversation removes that conversation and leaves the other data associated with your account in place. Data like your projects and your account information is kept until you delete it yourself or delete your account. The reverse is worth knowing too: if your goal is to remove your projects or account information, clearing your conversations won't accomplish that.